**Batching organizations into one request**

*I hold the parent organization's Compliance Access Key. Can I pass a list of organization IDs and get all Security posture results back at once?*

There's no batch form. Each Compliance API Security posture call reads exactly one organization, so you send one request per organization. Your parent key can name any linked organization, which means the same key works throughout a loop:

```bash
for org in $ORG_UUIDS; do
  curl --fail-with-body -sS \
    "https://api.anthropic.com/v1/compliance/organizations/$org/security_posture" \
    -H "x-api-key: $ANTHROPIC_COMPLIANCE_ACCESS_KEY" \
    -H "anthropic-version: 2026-10-21"
done
```

Fill `ORG_UUIDS` with space-separated `uuid` values from List organizations. The loop depends on the parent key: a key issued for a single organization can name only that organization.